`CMA_with_mongodb_atlas.ipynb` is the Claude Managed Agents cookbook in anthropics/claude-cookbooks that covers MongoDB Atlas end to end. It presents three connection paths: a host-side custom tool, a self-hosted sandbox, and self-hosted MCP. It also presents four retrieval patterns: vector, full-text, RRF hybrid, and `$graphLookup`. Its human-in-the-loop fraud-review agent records decisions and an append-only audit trail in the same cluster and pauses on risky cases through the `requires_action` gate. The notebook shows an auto-resolving gate for CI and the webhook handoff for production.